**Dashboard widget showing the five latest Claude Managed Agents sessions. Do I need to sort them client-side?**

The API already returns them that way. `GET /v1/sessions` in Claude Managed Agents (beta) sorts by creation time, and the `order` query parameter defaults to `desc`, which puts the newest sessions first. Page size comes from `limit`, so this request covers the widget:

```
GET /v1/sessions?limit=5
```

For the oldest sessions first, add `order=asc`. If the widget later gains a "load more" link, keep `order` unchanged while passing a `page` cursor. Each cursor encodes the `order` of the request that produced it, and reusing it with the other direction returns a 400 error.